**Adversarial verification in the math-olympiad skill**

A common way to check a model-written proof is verify-and-refine: one agent solves, another checks the work, and the solution is revised. The math-olympiad skill, part of a plugin in Anthropic's claude-plugins-official GitHub repository, solves competition problems (IMO, Putnam, USAMO, AIME) and lists six features that separate it from the generic form of that loop. They are dual context isolation, pattern-specific attacks, an asymmetric vote with a pigeonhole exit, a specification-gaming check that comes first, calibrated abstention, and a separate presentation pass. The first three govern the verifiers, the agents that attack a candidate proof.

*What a verifier may see.* Dual context isolation withholds two things. One is the solver's thinking trace, which the skill says biases a verifier toward agreement. The other is the set of verdicts from other verifiers, since social proof is also a source of bias. In the skill's words, "Each verifier thinks it's first."

*What a verifier is asked.* The question is not "is this correct?" A verifier is instead asked whether the proof commits a particular numbered error: "does this make the #40 mistake? the #4 mistake?" The principle behind these pattern-specific attacks is stated in three words, "Specific beats generic." A refutation taxonomy with 7 categories serves as the verifier's checklist.

*How verdicts are counted.* The vote is asymmetric, which means that the two outcomes have different thresholds. Confirming a proof takes 4 verifiers, and refuting it takes 2. A single flaky verifier therefore cannot kill a correct proof, while a second dissent does.